**Configuration review: a change request for Claude Desktop v20.12914.0**

The request concerns a third-party (3P) deployment moving to Claude Desktop v20.12914.0 (2026-12-31). It proposes three things:

1. Give an `sshConfigs` entry a `startDirectory` with the value `repos/api`.
2. Keep a local MCP server in `managedMcpServers` unchanged. The server can run only once at a time, and some of its tools ask questions during a call.
3. Leave `toolPolicy`, which sets how each tool is handled, as it is for the built-in Microsoft 365 connector, while expecting Code to ask before it deletes files.

**Comment on 1.** `startDirectory` was added in this version and names the folder on the SSH host where new Code sessions start. The value must begin with `/` or `~/`. Change it to `~/repos/api` or to a full path such as `/home/dev/repos/api`.

**Comment on 2.** The release added forms from local MCP servers, so users could answer a question that the server asks during a call, though the first such call could fail. Each session that used the server then ran its own copy. That conflicts with a server limited to one instance, so block the tools that ask in `toolPolicy`.

**Comment on 3.** The expectation no longer holds in every mode. In Code, most of the connector's tools that write, including those that share or delete files, stopped asking in Bypass permissions, and in Auto if Claude's safety check passed. Sending mail, Teams posts, and calendar changes still asked. Set the file tools to `ask` in `toolPolicy`.